**Q: We already have a Bedrock private offer. Anything to do before trying the Claude Platform on AWS?**

Contact your Anthropic or AWS account executive before getting started. Anthropic gave this advice to customers with an existing Bedrock private offer when it announced the Claude Platform on AWS on May 11, 2026, so that their discounts are applied correctly. The order matters because discounts cannot be applied retroactively to usage incurred before a Claude Platform private offer is accepted. A team that begins using the Claude Platform on AWS first and accepts its Claude Platform private offer later will not have the discount applied to that earlier usage.